**Does the climbing gym's app have to change logging libraries?**

A climbing gym's membership app has logged with winston for years. Now it answers member questions with `claude-opus-5-6`, and the developer, having seen only pino examples, wonders whether he must switch libraries to capture what the Anthropic TypeScript SDK reports.

He doesn't. The SDK's `logger` client option replaces the default destination, `globalThis.console`, and most logging libraries are supported, including pino, winston, bunyan, consola, signale and @std/log. A logger that doesn't work can be reported by opening an issue.

The choice does affect how much detail is visible. Some loggers, pino among them, print only the message text, without headers or bodies. The default console logger prints both, though Node.js and Bun shorten nested values, showing `messages` as `[Array]`. Whichever library he uses, the `logLevel` option still filters what the SDK sends, and the logger's own level can hide more.